**Q: How does Claude Code's sec-default mod handle our settings `mcp_tool` hooks and approval-gated skills at the permission check?**

At `tool.check`, the call of a settings `mcp_tool` hook that is or may be the organization's, which sec-default reads from `next.origin.hookOwner`, goes past the user tier, where the plugins a person installs sit. The same happens in the `.catch`, since a refused hook is skipped.

For skills, a person's plugin does not load by itself a skill that the organization has a person approve. sec-default is the mod that ships inside Claude Code as the security default for organizations.